To speed up a nightly export of Claude Science conversations, a developer at a materials lab added parallel workers. They all share one variable holding the latest page token, and now many requests fail with a 400 about an invalid cursor.

Cursors on the Compliance API's local session messages endpoint, available to Claude Enterprise organizations, are not interchangeable. Each one is bound to the session and the sort order it was issued under. Sending it with another session's ID, or with a different `order` value, returns 400 as an invalid cursor.

The fix is to keep one cursor per combination of session and order. `GET /v1/compliance/apps/sessions/local/{session_id}/messages` sorts oldest first by default and reverses with `order=desc`. Paging follows the same scheme as the local session list endpoint: take `next_page` from a response and send it as `page`, leaving the session ID and `order` unchanged for the whole walk.